Developers building full-stack applications in JavaScript or TypeScript on Convex can have Claude draw on Convex's official guidance while they work. That guidance spans how to set a project up, how to integrate Convex, and how to scale an application. The piece that supplies it is the Convex connector, which appears in the Claude marketplace on claude.com with an "Add to Claude" button.